Annika, a security consultant, opens her own Claude Code plugin after a few months away and can't remember what `misc.md` or `temp.sh` do. Before publishing, she wants a rule for what to call things.

The plugin-structure skill in Anthropic's plugin-dev plugin gives naming advice under three headings. Consistency means that related components share a name, so a `test-runner` command pairs with a `test-runner-agent` agent, and skill directory names match their purpose. Clarity means descriptive names such as `api-integration-testing/` and `code-quality-checker.md`; the skill says to avoid `utils/`, `misc.md` and `temp.sh`.

Length is a balance of brevity and clarity. Commands run to 2-3 words (`review-pr`, `run-ci`), agents describe their role clearly (`code-reviewer`, `test-generator`), and skills are named by topic (`error-handling`, `api-design`). Annika renames her two vague files after their purposes.